**Handover letter to the next maintainer of our Agent Skill**

Hello, and welcome. You are inheriting an Agent Skill: a main `SKILL.md` file and several bundled files that Claude reads when a task calls for them. Here is how I decided what to change, in case it saves you some guessing.

I based revisions on what I saw Claude do with the Skill in practice, never on what I assumed it would do. Four patterns were worth recording.

Sometimes Claude opened files in an order I had not anticipated. That is an unexpected exploration path, and it might mean the structure is less intuitive than it looks to the person who built it. At other times Claude did not follow a reference to an important file. For such a missed connection, the link might need to be more explicit or more prominent.

The other two patterns are about frequency. When Claude returns to one file repeatedly, that is overreliance, and you should consider moving the content into `SKILL.md`. When a bundled file is never accessed at all, there are two possible causes: the file might be unnecessary, or the main instructions might signal it poorly. Weigh both before you delete anything.

Give special care to the `name` and `description` fields in the metadata. They are what Claude uses when determining whether to trigger the Skill in response to the current task, so they are particularly critical. After any change in scope, reread them and make sure they still say plainly what the Skill does and when it should be used.